**Before I pay anyone for a logo, I'd like to see what past clients thought and what the person charges. Can the Fiverr MCP for Claude show me that, or does it only give me names?**

It gives you more than names. With Fiverr's MCP you can search freelance talent either by skill or by type of project. Once you have candidates, you can check their ratings, read their reviews, and browse their gigs along with the pricing. Fiverr's listing in the Claude marketplace presents all of this as something you do before you commit to a hire, and browsing and evaluating talent are open to everyone.